Agent memory at scale means the organization itself learns, argued Yusuke Kaji, Rakuten's General Manager of AI for Business, in a Q&A with Anthropic on Claude Managed Agents. He said institutional knowledge is fragmented across people, documents and systems, but with agent memory every insight one agent gains becomes available to the entire system. In his words, "Individual learning becomes organizational learning instantly." Kaji said the work this opens up consists of tasks that require the full breadth of what the organization knows.